**Five mistaken beliefs about Claude Managed Agents tools (beta)**

*"Each built-in tool has to be switched on."* Adding `{"type": "agent_toolset_20260401"}` to `tools` at agent creation is enough, because the toolset arrives with all of its tools enabled.

*"Listing three tools in `configs` limits the agent to those three."* The `configs` array holds per-tool overrides only. The baseline for all tools comes from `default_config`, so an allowlist needs that baseline turned off:

```json
{
  "type": "agent_toolset_20260401",
  "default_config": { "enabled": false },
  "configs": [
    { "name": "bash", "enabled": true },
    { "name": "read", "enabled": true },
    { "name": "write", "enabled": true }
  ]
}
```

*"On and off are the only choices."* A `configs` entry can also carry `permission_policy` (`permissionPolicy` in Java and PHP, `PermissionPolicy` in C# and Go). With it, an enabled tool's calls can run unconfirmed, require confirmation, or go to the server for a call-by-call evaluation.

*"Very long tool output is lost."* Output beyond 100,000 characters (about 25,000 tokens) is stored automatically as a sandbox file. What the model sees first is a truncated preview plus the file path, and it can read everything from that file.

*"The platform executes custom tools, and MCP tools are declared the same way."* Custom tools are user-defined, and your application runs them and sends the results back so that Claude can proceed. Tools that live on an MCP server reach the agent through the MCP connector instead.